**`linked_organization_spend_limit_reached` is resolved by the customer**

For this `402` in Claude Platform OAuth linked billing (beta), the fixes sit with someone who has the Admin or Billing role at the customer. In the Claude Console, that person can:

* Set or raise the cap for your app under Linked platforms, which replaces their default cap for all linked platforms.
* Raise the organization's monthly limit under Spend limits.
* Buy credits on the Billing page.

The Claude API response doesn't indicate which one applies. Some credits can't pay for these requests, so credits remain a possible cause even with a balance above $0 USD.